A key error crashes Owen's alerting script each time one of his deployment's runs fails. The script looks up `deployment_id` in the Claude API notification so that it can page the owning team.

Deployment runs have their own events in the Claude API's beta webhooks: `deployment_run.started`, `deployment_run.succeeded` and `deployment_run.failed`. Each carries `deployment_run_id`, the ID of the deployment run that triggered the event, plus `organization_id`, `workspace_id` and the deprecated `id`. A `deployment_id` field is not listed for these three types; it belongs to events with the `deployment.` prefix, such as `deployment.paused`. Owen changes the script, written in plain Python, to read the run's ID:

```python
data = payload["data"]
if data["type"] == "deployment_run.failed":
    alert = f"Run failed: {data['deployment_run_id']}"
```

His script can no longer count on the payload to name the parent deployment.